**Reading `stop_reason` before trusting structured output**

Structured outputs is the Claude API feature that constrains a response to a JSON schema. It has two forms: JSON outputs, where the reply itself follows the schema, and strict tool use, where a tool marked `strict: true` receives input that follows its schema. In both forms, the `stop_reason` field tells your code whether the result is safe to consume. JSON output should be parsed only when the value is `end_turn`, and a strict tool's input only when it is `tool_use`. Under any other value, the content might not match the schema.

Several kinds of early stop explain the rule. When the token limit ends a response, `stop_reason` is `"max_tokens"`. Such a response can halt before it actually reaches the limit, and what it holds might be short, empty, or incomplete.

A safety refusal is harder to notice, because it arrives with a 200 status code. A schema does not switch off Claude's safety and helpfulness properties, and the refusal message takes precedence over the schema's constraints. The response carries `stop_reason: "refusal"`, and the tokens that were generated are billed.

Stop sequences, the strings that you supply to end generation, interact with the schema too. One can end the JSON early only at a position where the schema permits that text, such as inside a string value. At any other position, the sequence counts as output that doesn't match the schema.

The value `end_turn` does not remove every surprise. On Claude 5.5 and earlier models, some problems have different causes, and one example is enum values that come back with different capitalization.